**Managing Zoom meetings from code with help from Claude**

A developer who wants software, not a person, to create Zoom meetings, change their settings, manage participants and delete meetings can do all of that through the Zoom REST API. Guidance for this job ships with the Zoom plugin for Claude, which is partner-built and published in Anthropic's knowledge-work-plugins GitHub repository. Among the plugin's use-case guides, the one that covers hands-off meeting management is titled "Meeting Automation".